**Has the recipient litigated before, and who represents it?**

A recipient that sues repeatedly or readily files declaratory-judgment actions alters the decision to send a cease-and-desist letter. Past IP cases on either side are found through a quick pass of PACER / Court Listener, and earlier cease-and-desist campaigns in the industry are noted. Known outside IP counsel is identified where possible, and finding none still counts as information. Both checks, "Litigation history" and "Counsel", are part of the diligence that Anthropic's `/ip-legal:cease-desist` skill requires before drafting.